**Q: Before I write a parser, could someone show me what the JSON looks like when the Claude API's Get Tunnel request succeeds? I'd love to know which fields to expect.**

Here is the example 200 response for `GET /v1/tunnels/{tunnel_id}`, which fetches one MCP tunnel:

```json
{
  "id": "id",
  "archived_at": "2019-12-27T18:11:19.117Z",
  "created_at": "2019-12-27T18:11:19.117Z",
  "display_name": "display_name",
  "domain": "domain",
  "type": "tunnel"
}
```

It shows six fields: `id`, `archived_at`, `created_at`, `display_name`, `domain` and `type`. The `type` value is `"tunnel"`, and both `archived_at` and `created_at` are timestamps written like `"2019-12-27T18:11:19.117Z"`.

Get Tunnel is part of the research-preview Tunnels API, which requires the `anthropic-beta: mcp-tunnels-2026-06-22` header and may change without a deprecation period.